Workspace roles are a role set on Claude Platform that is distinct from organization roles. There are four, and each carries the `workspace_` prefix: `workspace_user`, `workspace_developer`, `workspace_admin` and `workspace_billing`. The organization roles of a Claude Console organization are written without that prefix (`user`, `claude_code_user`, `developer`, `billing` and `admin`), which makes the two lists easy to tell apart. Workspace members are among the things managed through the Admin API, under `https://api.anthropic.com/v1/organizations/*`.